**Do I have to stitch streamed chunks together myself?**

*I've always assumed streaming means keeping my own buffers: one for text, one for tool-call JSON fragments, plus a usage counter. I'm about to write that around `client.messages.stream()` in the Claude API Python SDK. Any pitfalls?*

Skip that code. The `client.messages.stream()` helper accumulates state as events arrive, and it assembles the text, the tool inputs and the usage for you. Read all three from the message that `stream.get_final_message()` returns instead of collecting them from individual events.

Your assumption does fit the lower-level form. Passing `stream=True` to `client.messages.create()` gives you a raw event iterator with lower memory use, and it does no final-message accumulation. Since you are using the helper, let the SDK do the assembly.